When a deployment in the Claude API's beta Deployments API needs to be archived, the client takes that deployment's ID, substitutes it for `{deployment_id}`, and sends a POST request to the path ending in `/archive`. Archiving has this dedicated endpoint, separate from the one used for updates, and the operation is called Archive Deployment.

```http
# Archive Deployment
POST /v1/deployments/{deployment_id}/archive
```